# Troubleshooting: a Claude Code turn ends with no answer

These four messages each follow an automatic retry that Claude Code has already made.

**`Connection lost before a response was produced`**
The connection dropped after Claude finished thinking but before it started any text or tool call. Claude Code re-issued the request up to two times in quick succession, and the connection kept dropping. A drop that comes earlier, before any part of the response (including thinking) is complete, is retried with exponential backoff and the turn carries on, even if text had started streaming. Before v2.1.227, this message read `Connection closed while thinking, before producing a response`.

**`Your computer went to sleep before a response was produced`**
Sleep broke the connection, and the turn ended between the end of thinking and the first text or tool call. Claude Code retries sleep interruptions at the same points as dropped connections. During those retries, the label reads `Connection lost while your computer was asleep` once it names the specific reason.

**`The response stalled before a response was produced`**
The stream stalled a second time after thinking and before any text or tool call. When a stream stalls at that point, or after the response headers but before any of the response, Claude Code aborts the connection and streams the request again at most once. Before v2.1.227, the wording was `Response stalled while thinking, before producing a response`.

**`No response from API`**
The API never sent response headers for a streaming request on a connection where the first-byte deadline runs. At that deadline Claude Code aborts and re-sends within its retry budget, and this error appears if the deadline fires for a re-send as well. Setting `CLAUDE_CODE_RETRY_WATCHDOG` makes Claude Code keep re-sending within the budget instead.